A school administrator has already identified last week's staff meeting and wants the materials attached to it. The IT contractor helping him needs to know which input to supply and which permission the Zoom app must hold.

They are using the partner-built Zoom plugin for Claude from Anthropic's knowledge-work-plugins repository, which bundles Zoom's hosted MCP server, a set of tools that AI agents can call. The plugin's `zoom-mcp` skill lists `get_meeting_assets` for this job. Its one listed parameter, `meetingId`, is required, and it takes the meeting's ID or UUID:

```text
get_meeting_assets  meetingId: "MEETING_ID_OR_UUID"
```

The tool needs the OAuth scope `meeting:read:assets`, the permission described as "View a meeting's assets". The contractor should note that Zoom MCP uses its own granular scopes, which are not the same as the older broad REST scopes.